**Help desk ticket: "Can my team use `claude-mythos-5`?"**

**Request, from an application security lead:** We want to try Claude Mythos 5 for reviewing our own services for vulnerabilities. I found the Claude API model ID, `claude-mythos-5`. Is knowing the ID enough?

**Reply from the platform desk:** The ID is correct for the Claude API, but it is usable only by organizations that Anthropic has verified. Access comes from applying to whichever Anthropic verification program covers the use case. The Cyber Verification Program is one example of such a program. Until our organization is verified, Claude Mythos 5 is not available to us.

**Follow-up:** Is it a bigger model than Claude Fable 5, then?

**Reply:** No. Claude Mythos 5 and Claude Fable 5 are one model. The Mythos offering is meant for defensive cybersecurity work by verified organizations, and it carries the same specifications and the same pricing as Claude Fable 5.

**Follow-up:** How does the newer Claude Fable 5.2 compare?

**Reply:** On four points it is level with Claude Mythos 5: a 1M-token context window, 128K max output, adaptive thinking that is always on (the model chooses how much to think), and a default effort of `high` on the Claude API. It differs on two. Claude Fable 5.2 costs $8 per million input tokens and $40 per million output tokens, where Claude Mythos 5 costs $10 and $50. Its reliable knowledge cutoff is June 2026, five months later than January 2026 for Claude Mythos 5.

**Status:** Waiting for the requester to choose the verification program that matches the use case.